The Claude Code Migration Kit is reference code licensed under Apache-2.0 and published as a companion to the blog post "How Anthropic runs large-scale code migrations with Claude Code." It is not accepting contributions. Users are welcome to fork the repository, anthropics/code-migration-kit-with-claude-code, and adapt its dependency mappers for their own ecosystem. The license text is in the repository's LICENSE file.